Once a custom tool's code has finished, the client has to hand the outcome back to the agent and say which call it answers. It takes the `id` from the `agent.custom_tool_use` event, places it in `custom_tool_use_id`, and adds the output text and an `is_error` value. In the Claude Managed Agents beta, the event built this way has the type `user.custom_tool_result`. Here `event` is the tool use event, in Python:

```python
client.beta.sessions.events.send(
    session_id,
    events=[
        {
            "type": "user.custom_tool_result",
            "custom_tool_use_id": event.id,
            "content": [{"type": "text", "text": "Deployed to staging."}],
            "is_error": False,
        },
    ],
)
```